# Support thread: "My Managed Agents webhook was switched off right after setup"

**Developer:** I registered a webhook endpoint for Claude Managed Agents (beta) and it went to `disabled` at the first event. The `disabled_reason` is `auto-disabled: endpoint URL resolved to an invalid address`. The hostname points at a machine on our private network. Could I put a public redirect in front of it?

**Reply:** That reason means the URL resolved to a non-public IP address when Anthropic connected, which disables an endpoint immediately. A webhook URL must use HTTPS on port 443, and its hostname must be publicly resolvable.

A redirect won't help. Redirects are never followed, and a `3xx` response disables the endpoint straight away with a different reason, `auto-disabled: endpoint URL returned a redirect (3xx)`.

You have two ways forward.

**Keep the URL.** Make the hostname resolve to a public address, then re-enable the endpoint in Console. Auto-disable is reversible once the issue is resolved.

**Change the URL.** Add a new endpoint with the new URL and the same event types, then delete the old endpoint. Re-enabling doesn't apply once you have replaced it. The new endpoint comes with its own signing secret, a 32-byte value that starts with `whsec_`. It appears once, at creation, so save it securely then and update `ANTHROPIC_WEBHOOK_SIGNING_KEY` to it.

**Developer:** Will the events from this morning come through after the fix?

**Reply:** No. Events emitted while the endpoint was disabled aren't replayed. List or fetch the affected resources through the API to catch up on their state.